Late in the afternoon, a data analyst called Jonas asks Claude Code to pass a summary of his cleaned dataset to a second session where he is building charts. The summary doesn't go through, and he sees `that session has not exited, but the connection to it was refused`. He wonders whether the chart session has ended and whether its work is gone.

The wording answers part of that worry. The other Claude Code session hasn't exited; what failed was the connection to it. The recovery step for this message is to ask Claude to try again later. Jonas leaves the chart session as it is, carries on with another cleanup task, and after a while tells Claude, "Try sending that summary to the other session again."